A 400 error stops Fatima's apply. She is a contractor configuring a publisher's workspace, she has put `efs-2026-10-01` in `betas` as required, and she is trying to send transcript copies to outside storage. The syntax looks right, so she suspects something on the account.

She is looking in the right place. In the Anthropic Terraform provider (public beta), the `inference_data_privacy` block of `anthropic_beta_workspace` sets where retained inference data and transcript copies go and whether Anthropic's human review applies. Some of its members depend on what Anthropic has enabled for the organization. Setting `transcripts_storage`, or an `external` `safeguards_storage`, requires that Anthropic has enabled the organization for External Storage. Setting `human_review` requires that it has enabled human review control. Otherwise the apply fails with a 400.

Fatima has to wait until Anthropic has enabled the publisher's organization for External Storage before applying again.